Anthropic's content delivery network (CDN) can read some data even when a Claude Enterprise organization uses an MCP tunnel. Tool arguments and results are readable to it on the hop between a member's app and Anthropic. It can also read a credential that the organization sends to Anthropic, for example a token for an MCP server or an OAuth client secret. The tunnel's TLS session protects only the hop from Anthropic to the organization's proxy and doesn't prevent either kind of reading.